A large codebase involves dozens of task types, and most sessions need only some of the expertise behind them. Security review guidance matters while Claude checks code for vulnerabilities; document processing guidance matters once a code change leaves documentation to be updated. Anthropic's May 2026 article on Claude Code explains that such knowledge can be offloaded and brought in on demand instead of occupying context in every session, a technique called progressive disclosure. The Claude Code feature that does this is the skill.